An IT distributor bundles software licenses for small businesses and has added Claude API access to its catalog. Its engineer borrowed profile-creation code from a friend who builds a note-taking app, and asks whether it can run unchanged before customers connect their own Claude organizations.

It needs one addition. A user profile on Claude Platform has one of two types, `application` or `passthrough`, set by `access_type`. Leaving `access_type` out, as the borrowed code does, creates an `application` profile. An organization that resells API access also sends this field in the request that creates the customer's profile for Linked billing:

```json
"access_type": "passthrough"
```

The distributor resells access, so each customer profile that it creates for linking gets that field. Linked billing is in beta, so endpoints, parameters, and behavior can change, and it might not be suitable for production use.